**Q: What teardown should happen in a Windows Zoom Video SDK app when a participant ends their screen share, including the window that was displaying it?**

The `ScreenShareManager` example in the partner-built Zoom plugin, part of Anthropic's knowledge-work-plugins repository, takes three steps on `ZoomVideoSDKShareStatus_Stop`. If the share is subscribed, it calls `unSubscribeWithView(mainShareWindow_)` on the share action's canvas. Next it removes the subscription from tracking. Finally it calls `InvalidateRect(mainShareWindow_, NULL, TRUE)` to clear the share window or show a placeholder.

```cpp
auto* sub = FindSubscription(action);
if (!sub) return;

IZoomVideoSDKCanvas* canvas = action->getShareCanvas();
if (canvas && sub->isSubscribed) {
    canvas->unSubscribeWithView(mainShareWindow_);
}

RemoveSubscription(action);

InvalidateRect(mainShareWindow_, NULL, TRUE);
```

`mainShareWindow_` is the `HWND` given to the constructor. A share that was never tracked causes an early return.